A nightly job at a construction firm hangs until it times out. It loops until the newest build of a site-report extension becomes the one employees receive, and last night that moment never came.

The loop rests on a false assumption about the Claude Enterprise Plugins API. With content scanning on, a plugin version saved in claude.ai or stored by Git synchronization might wait for its scan before being served. It is served only when its `content_scan` reads `completed` with `pass` or `warn`, and then normally without anyone choosing it. A passing result has this shape:

```json
{ "status": "completed", "assessment": "pass", "reason": null }
```

A waiting version might never be served, for instance when the scan fails or an upload cancels the wait. The job should therefore stop polling for `latest_version_id` to equal `served_version_id` and inspect the version's own scan result.